# Help desk troubleshooting: Claude for Government, November 2026 releases

**A device receives no settings.** Check the device's `bootstrapUrl`. Claude for Government release 2026.11.10.1 removed the `/gateway-api/bootstrap` address as a breaking change, and a device whose `bootstrapUrl` ends in it gets no settings. Replace the value with the documented address, which ends in `/gateway-api/user/bootstrap`.

**Claude Desktop has nothing to open after a restart.** Look at the member's settings in the Admin Console. Release 2026.11.05.1 made a breaking change for members who have **Chat in Claude Desktop**, **Cowork in Claude Desktop**, and **Code in Claude Desktop** all off and no **Claude Desktop home** chosen. **Separate settings** counts as no choice. Claude Desktop 1.52386.0 or later kept Cowork on for these members until November 9, 2026, 00:00 UTC (November 8, 7 PM Eastern). From then they may be asked to restart, and after the restart the app has nothing to open for them. Earlier versions keep Cowork on, so two members with identical settings can report different results.

**A bookmarked chat link or the old sign-in page no longer works.** Release 2026.11.02.1 removed browser access to Claude for Government Web, including its sign-in page and saved links to chats. The same release changed the agency's Claude for Government address to open the web portal.

**The connection is no longer called "Gateway".** This is an intended rename. Release 2026.11.10.1 changed the name that Claude Desktop shows for its connection from "Gateway" to "Claude for Government" on Claude Desktop 2.2553.0 or later. Help desk scripts that tell members to look for "Gateway" need the new name for those versions.